**Claude Code Linux binaries and code signing**

Claude Code's Linux binaries have no individual code signature. How their integrity gets checked depends on the installation route. A binary downloaded directly from the `claude-code-releases` bucket, or placed by the native installer, is verified through `manifest.json`, the per-release file of SHA256 checksums signed with an Anthropic GPG key (manifest signatures exist for releases from `2.1.89` onward). An installation through apt, dnf, or apk is checked automatically by the package manager, which uses the repository signing key.